There is no need to wait for active runs to finish before improving an agent on Claude Managed Agents (beta). A developer can adjust the system prompt or attach another tool while sessions are underway, and those sessions carry on with the configuration they started from. The change lands as a separate, immutable version, and each session was tied to its own version when it was created. The mechanism behind this is agent versioning.